# From a first Cowork session to recurring work

Claude Cowork is meant for tasks in which a person describes an outcome and Claude works through the steps, using files and connectors along the way. On accounts with the legacy layout, a session begins by selecting **Cowork** rather than **Chat** in the message box, on claude.ai or in Claude Desktop.

Two messages can appear before any work is done, and they mean different things. A request to upgrade, shown upon selecting **Cowork**, indicates that the feature is not part of the user's plan. The message "Setting up Claude's workspace..." reports a download in progress: Claude Desktop is fetching the workspace in which tasks run on the user's computer.

After the first sessions, three features support work that returns again and again, and each answers a different need.

*Projects* address organization. A project keeps folders, instructions, and memory together, which suits someone who comes back to the same body of work repeatedly.

*Plugins* address capability. Installing one gives Cowork skills and connectors for a particular role.

*Scheduled recurring tasks* address timing. Scheduling a task makes it run on a cadence.

A person who prepares the same report every month, for example, would look to a project for keeping the report's folder and instructions together, to a plugin for role-specific skills and connectors, and to scheduling for the monthly run.